Sharded Postgres at PlanetScale goes by the name Neki, and it is one of four database systems for which Claude can gain expert skills, the other three being MySQL, PostgreSQL and Vitess. Those skills come bundled, alongside an MCP server that connects Claude to PlanetScale resources, in the PlanetScale plugin on the Claude marketplace.